The Synopsis, Section 1.1 of protocols drafted by the clinical-trial-protocol skill in Anthropic's anthropics/healthcare repository, is a two-column table laid out as Field | Content. It has 12 rows, in this order: Title, Short Title, Protocol Version and Date, Study Description, Objectives, Endpoints, Study Population, Phase, Description of Sites, Description of Study Intervention(s), Study Duration and Participant Duration. The skill's Step 2 subskill instructs Claude to generate it as a comprehensive synopsis table.